An engineering manager sees a clear upward trend on a dashboard, yet no team will claim the system behind it. Anthropic had a similar episode, recounted by Sachin Malhotra in an article dated September 14, 2026. By October 2025, Anthropic's test impact analysis service, which selects the tests that run on each code change, was showing signs of strain, and the team was paged two days straight. The first patch was easy: they doubled the cores running the service, knowing the relief would be fleeting. It lasted 70 days. Malhotra notes that ownership was murky even when the trend line was clear. No one wanted to own another piece of infrastructure, and the CI team had larger priorities, or in his words "bigger fish to fry."